`redirectHost` is an enum attribute of `inferenceIdpOidc`, the object that describes an organization's OpenID Connect identity provider to Claude Desktop on third-party (3P) since version 2.7032.0. It sets the host in the sign-in redirect and takes one of two values, `127.0.0.1` or `localhost`. Use `localhost` only if the redirect URI registered at your identity provider specifies it, as in `http://localhost:<port>/callback`.